**Q: Where does the Claude for Teachers lesson planner get its guidance on English lessons?**

It comes from `references/ela.md`, a file in the GitHub repository anthropics/k12-teacher-skills, at the full path `plugin/skills/k12-lesson-plan-creation/references/ela.md`. The file holds the lesson pedagogy for ELA (English language arts). The `k12-lesson-plan-creation` skill loads it when the subject of the requested lesson is ELA. That skill is one of four agent skills included with Claude for Teachers, and it builds classroom-ready, standards-aligned lesson plans, optionally aligned to a teacher's curriculum. The ELA file covers what Claude should clarify with the teacher, how to ground the lesson in standards, and how to structure the lesson for each grade band.